A database tooling startup has a chat helper that plans migrations. Planning deserves careful work, but a one-line recap afterward is routine.

Per-message effort, in beta on the Claude API, lowers the effort level for the follow-up. With the Python SDK and Claude Opus 5.6:

```python
client = anthropic.Anthropic()

response = client.beta.messages.create(
    model="claude-opus-5-6",
    max_tokens=4096,
    output_config={"effort": "high"},
    messages=[
        {
            "role": "user",
            "content": "Plan a migration from SQLite to PostgreSQL in three short steps.",
        },
        {
            "role": "assistant",
            "content": "1. Export the SQLite data. 2. Create the PostgreSQL schema. 3. Import the data and verify row counts.",
        },
        {"role": "system", "content": [], "output_config": {"effort": "low"}},
        {"role": "user", "content": "Summarize the plan in one sentence."},
    ],
    betas=["mid-conversation-output-config-2026-07-01"],
)
```

The top-level `output_config` remains `high`. The empty system message switches to `low` from the next user turn, so the summary is written at the lower level. The call goes through `client.beta.messages.create`, with the beta value passed in `betas`.